A client built for the Claude Opus 5 fast mode research preview attaches the `fast-mode-2026-02-01` beta header to its calls. After moving to Claude Fable 5.2 on the Claude API, that client may keep the header or drop it, because Messages API requests work either way. Claude Mythos 5.2 likewise needs no header for fast mode in Messages API requests. What still selects fast mode for Claude Fable 5.2 on the Claude API is the setting `speed: "fast"`.